# One workday, five sessions: following a user through the Compliance API

Priya works at a Claude Enterprise organization that has the Compliance API enabled, and she is signed in with her Enterprise account. The Compliance API returns her session transcripts through two endpoint families: local (`/v1/compliance/apps/sessions/local`) and remote (`/v1/compliance/apps/sessions/remote`). A `product_surface` value in each response identifies the product.

**9:00.** She opens Cowork in Claude Desktop, and the task runs on her laptop. This is a local session labeled `cowork`.

**10:30.** From claude.ai on her phone, she starts another Cowork session, which runs in an Anthropic-managed cloud environment. It is the same product, but the session is remote and labeled `cowork_remote`. A cloud run of a Cowork scheduled task would carry that label too. Coverage of both Cowork variants is stable.

**13:00.** She uses the Claude add-in in the Excel web app. Claude for Microsoft 365 sessions are local in both the desktop and the web apps, so this one appears as `office_agents/excel`, with stable coverage. PowerPoint, Word, and Outlook use `office_agents/powerpoint`, `office_agents/word`, and `office_agents/outlook`.

**14:15.** In Slack, she starts a Claude Tag session, which her company runs on a self-hosted runner pool. The remote endpoints return it as `claude_tag`, exactly as they would had it run in an Anthropic-managed environment. This coverage is in beta.

**16:00.** She asks a question in the classic side panel of Claude in Chrome. That surface, like Chrome's scheduled shortcuts, yields a local session labeled `claude_in_chrome`, with beta coverage. Other Claude in Chrome conversations can be remote sessions or chats, so the product name alone does not settle where to look.

Collecting the whole day takes both families: three sessions are local and two are remote.